**I have to justify an LLM support project to my director. Which signs say that automating with Claude makes sense for us?**

Check your support operation against the five indicators that Anthropic gives for automating portions of customer support with a large language model (LLM) such as Claude:

1. You receive a high volume of repetitive queries.
2. Answers depend on synthesizing information quickly.
3. Support has to be available 24/7.
4. Capacity must scale rapidly during peak periods.
5. You want a consistent brand voice.

When you present the case, keep the scope accurate. These indicators concern automating portions of the support process, and one stated benefit is that Claude frees human agents to work on more complex issues.